**A thread I never created, `anthropic.advisor`, showed up in my Managed Agents session. What is it and what events should I expect?**

That is an advisor consultation. When the primary thread in Claude Managed Agents (beta) asks its advisor model for guidance, the platform spawns a thread under that reserved name, and the thread terminates itself once the consultation completes. The usual sequence is:

1. `session.thread_created`
2. `session.thread_status_running`
3. `agent.thread_message_received`, the advice delivered to the primary thread
4. `session.thread_status_idle` with `stop_reason: end_turn`
5. `session.thread_status_terminated`

To recognize these events, match `anthropic.advisor` in `agent_name` on the lifecycle events and in `from_agent_name` on the advice event. The order is typical only: the advice can come after the idle and terminated events. Advisors aren't available on Amazon Bedrock.